**Pre-built finance agent reference architectures from Anthropic**

Anthropic has shipped ten pre-built agent reference architectures for financial services work. A reference architecture in this sense is a template: it packages the skills, tools, and data connections that one specific workflow needs. Skills are reusable, encoded workflows made of instructions, templates, and optionally scripts, which teach Claude to complete a task in a repeatable way. The templates are not fixed. A firm can customize them to its own modeling standards, its data sources, and its review steps.

The ten architectures fall into two groups of five. The first group, research and client coverage, contains Pitch builder, Meeting preparer, Earnings reviewer, Model builder, and Market researcher. The second group, finance and operations, contains General ledger reconciler, KYC screener, Month-end closer, Statement auditor, and Valuation reviewer.

Each role can be run in one of two ways. It can run as a plugin in Claude Cowork and the Microsoft 365 add-ins, which is desktop use with a human in the loop. A plugin is an installable package that bundles skills, subagents, and connectors for a specific job, and Claude Cowork is the desktop application in which Claude works across local files and connected apps. Alternatively, the role can run via Claude Managed Agents in the Claude Platform, where a firm builds an agent and Anthropic runs it as a cloud service.

According to Anthropic's guide for the financial industry, the choice of route does not remove the analyst. Either way, analysts stay in the loop, "reviewing, iterating on, and approving the agent's outputs before anything moves downstream."